**Q: We have the plugin-only MCP policy. Can I get around it by importing servers, and will `/import` fail completely if I try?**

Importing doesn't bypass it. When managed settings set `strictPluginOnlyCustomization` to `true` or to a list that includes `mcp`, Claude Code allows only MCP servers that plugins provide, and both import paths respect that.

`claude mcp add-from-claude-desktop` lists every server you select as not imported, giving the plugin-only restriction as the reason. The `/import` command reports the same restriction for each MCP server it tries to add, but it doesn't fail as a whole: it still imports the other items it found.

Before v2.1.284, these commands saved the server and reported success, though the server never loaded.